In his second week at a logistics company, a new analyst needs to send a report to the head of a warehouse team. He doesn't know who that person is, which site they work from, or how to reach them, and he isn't sure who that team reports to either.

If his company uses UKG for HR and has access to UKG Bryte, the Claude marketplace plugin that connects UKG data to Claude, he can look this up in Claude. UKG Bryte reads people data from UKG: the employee directory, employment details, work locations, work email, reporting lines, team rosters and org charts. The roster shows who is on the warehouse team, the reporting lines show who leads it, and the directory data supplies the location and work email. He sees only what his UKG permissions allow.